**Finished writing `index.ts` for the TypeScript MCP client tutorial. How do I launch it against a server?**

Compile it first, then give it the full command that starts the Model Context Protocol (MCP) server. The client from the "Build an MCP client" tutorial takes a command plus its arguments, so the program that runs the server (`uv` or `node`) comes before the path:

```bash
# Build TypeScript
npm run build

# Run the client
node build/index.js uv --directory /path/to/server run server.py # Python server
node build/index.js node /path/to/build/index.js # Node.js server
```

In the Node.js line, the first `node build/index.js` is your client, and the second `node` with its path is the server that the client starts.